Several Claude Code background sessions can work on one git repository at once, all reading the same checkout but each writing to a separate one. A session launched with `claude --bg`, or dispatched from the research-preview agent view, starts out in your working directory, and Claude relocates it ahead of its first file edit. From then on, isolation is enforced on the session and on every subagent it spawns. The destination is an isolated git worktree under `.claude/worktrees/`. There are exceptions: some situations skip isolation, and a setting can turn it off.